**Q: I called SDKAuth in my Zoom Windows app and I'm just sleeping in a loop until the callback fires. That should be enough, shouldn't it?**

Sleeping alone skips a step that the Zoom plugin for Claude (in Anthropic's knowledge-work-plugins repository) marks as critical. Its Windows authentication guide says to process Windows messages for SDK callbacks such as `onAuthenticationReturn`, the callback that reports the authentication result. While waiting, the example app runs this on every pass of its wait loop:

```cpp
MSG msg;
while (PeekMessage(&msg, NULL, 0, 0, PM_REMOVE)) {
    TranslateMessage(&msg);
    DispatchMessage(&msg);
}
```

The comment above that code reads "CRITICAL: Process Windows messages for SDK callbacks!" The example does sleep briefly as well, but only after pumping messages on each pass.